**What triggered this result, and why the answer can be missing**

To see where the message behind a result came from, a TypeScript Agent SDK app reads the `SDKMessageOrigin` that Claude Code itself assigned to the triggering user message. Expect Claude Code's value there, not an echo of the one you supplied. Code has to handle the case with no value: a startup error precedes any user turn and has none, and neither does a turn begun by a message lacking both `origin` and `isSynthetic`. The field is `origin` on `SDKResultMessage`.